Marcus runs deployments for a small company whose Mac app hosts video meetups through the Zoom Video SDK. A desktop engineer asks him for the address that the app should call to get its token, after searching the Zoom Marketplace for it without success.

The engineer was looking in the wrong place. In the macOS Video SDK reference of the partner-built Zoom plugin (GitHub repository anthropics/knowledge-work-plugins), this address is the environment variable `VIDEO_SDK_TOKEN_ENDPOINT`. It is required, it holds the URL from which the desktop app fetches its token, and its value comes from the developer's own backend deployment config.

The Marketplace supplies `ZOOM_VIDEO_SDK_KEY` and `ZOOM_VIDEO_SDK_SECRET`, while the token is generated by a server. Marcus therefore opens the backend deployment config, copies the token URL, and the engineer sets it as `VIDEO_SDK_TOKEN_ENDPOINT`.